**Who checks that a replacement is unique, the API or me?**

*I was under the impression that Anthropic's servers validate `str_replace` calls before they reach my app, so anything I receive is safe to apply.*

That check belongs to your application. The Claude API's text editor tool (`str_replace_based_edit_tool`, type `text_editor_20250728` for Claude 4 and later models) is a client-side tool that runs in your environment. Its `str_replace` command requires an exact match for the text to be replaced, which arrives as `old_str`.

Before editing, your code should ensure that there is exactly one match for that text. If there are none or several, return an appropriate error message in a `tool_result` with `"is_error": true`. Make the edit only when the count is one, which avoids unintended changes elsewhere in the file.